**If we max out our monthly Claude Tag budget mid-task, does Claude finish the job and bill the overage?**

No. When usage reaches the spend limit, the monthly cap on how much of your organization's usage balance Claude Tag can use, Claude stops. It tells the requester in the Slack thread that it couldn't finish.

The requester can then ask an admin to raise the limit. Admins do that on the usage page at `claude.ai/admin-settings/usage/claude-tag`, where the amount can be changed at any time. The limit also resets at the start of each month.